**Memo to the security team: what accepting EFS terms puts on your desk**

To: Security operations
Re: Enterprise Frontier Safeguards (EFS), beta, on Claude Platform

Our Organization Admin plans to accept the EFS terms. Four consequences involve your team.

**Deadlines we may be asked to confirm.** Before acceptance, Anthropic's Verification Portal can ask us to commit to answering Anthropic's alerts within 48 hours and reporting back within 7 days. It can also ask for phishing-resistant multi-factor authentication. Traffic separation depends on how an organization is classified: **Internal use** (only our team uses Claude) means separating with workspaces within 2 weeks, and **Customer use** (outside people use our product) means separating with user profiles before we serve customers.

**Activity recording starts.** Acceptance turns on the Compliance API for our organization and for any other eligible organization linked to our Verification Portal profile. Organizations that we link afterward can get it too. We can't switch it off ourselves in a Claude Console organization that has EFS.

**Copies of traffic may be kept.** With access, any workspace configured to retain data may hold copies of API requests and responses, in Anthropic-managed storage or in our own bucket. You can read a copy in two cases only: we connect **Safety Case and Transcript storage**, or Anthropic flags it for our review. Later changes to workspace or organization settings don't delete what was already kept.

**Anthropic's access gets recorded.** Access Transparency records Anthropic personnel access to the data it covers. On Claude Platform it turns on per workspace, for example when EFS is turned on there, and it can't be turned off afterward. Our Anthropic account team can say which organizations and workspaces have it.